Which role lets a caller with Google Cloud credentials work with the Safety Cases that Anthropic sends? The beta Safety Cases API on Claude Models on Google Cloud (Anthropic managed) requires the IAM permissions for Safety Cases. They apply to all workspaces rather than one, which is the reason to grant them to as few callers as possible. A role that already contains these permissions is `roles/claude.admin`.